**Placement rules: organization first, then workspace**

Where traffic belongs under Enterprise Frontier Safeguards (EFS), in beta on Claude Models on Google Cloud (Anthropic managed), is decided at two levels.

**Rules that apply to the organization**

1. HIPAA readiness and EFS exclude each other. An organization with HIPAA readiness turned on can't get EFS.
2. Workloads with protected health information (PHI) run in a separate organization that has HIPAA readiness on.
3. HIPAA readiness needs a Business Associate Agreement (BAA) with Anthropic. That BAA rules out EFS on two other platforms, while on this one it doesn't block EFS by itself. A company with both a BAA and Legacy Zero Data Retention (ZDR) uses EFS in a new organization.
4. Existing Anthropic access programs can conflict. The Cyber Verification Program can be combined with EFS and some other programs can't, so report the programs that your organizations use to your Anthropic account team or Anthropic support.

**Rules that apply to the workspace**

5. EFS has workspace scope. Once on, it applies to all requests and all models in the workspace, so covering only part of your traffic takes separate workspaces.
6. The Default Workspace is excluded from EFS.
7. With a Legacy ZDR arrangement, create a new workspace and pick the **Enterprise Frontier Safeguards** card while creating it. The Claude Console doesn't let you select the card for an existing workspace on **Legacy ZDR**.
8. No PHI may be sent to an EFS workspace. EFS isn't a HIPAA-eligible service, and your BAA doesn't cover it.

Some setup choices can't be undone, so apply these rules while planning.